A contractor has finished his part of a mobile app, and Leila, the engineering lead, needs to look up his entry in the app's workspace, possibly change it, and eventually take him off. Her internal tooling is written in Rust.

With the Anthropic Rust SDK, `client.organization().workspaces().members()` addresses a single workspace member at `/v1/organizations/workspaces/{workspace_id}/members/{user_id}`, a path that combines the workspace ID with the user ID. Three methods use it. `retrieve(MemberRetrieveParams)` sends `GET` to read the membership, and `update(MemberUpdateParams)` sends `POST` to change it. Awaiting either one returns a `WorkspaceMember`. When the contract closes, Leila calls `remove(MemberRemoveParams)`, which sends `DELETE` to that path. Its return type is different, so her code handles a `MemberRemoveResponse` rather than a `WorkspaceMember`.